A game studio runs its Claude API projects from a Claude Console organization, with one workspace per title. The build engineer wants a script that puts a spending ceiling on each new prototype's workspace and removes it when the prototype is retired.

The spend limits endpoints, found at `client.beta.organization.spend_limits` in current Anthropic SDK releases, are among the endpoints for Claude Enterprise organizations, which call them with a scoped key from claude.ai. An early-access preview opens them to some Console organizations too. An organization in that preview uses its admin credential instead of the scoped key, and it can set, read, list and delete spend limits on the organization and on its workspaces.

Those operations cover the studio's plan: set a limit when a prototype starts and delete it at the end. Access is limited to some Console organizations, so the engineer should confirm that the studio is included before building on it.